# How to create an environment for your own workers on a self-hosted Claude Managed Agents server

A worker runs an agent's built-in tools, such as `bash`, for the sessions in an environment. The quickstart stack and the Kubernetes Helm charts each create an environment and run its workers, so these steps are needed only when those workers aren't enough. Your own workers use the `ant beta:worker` commands and SDK workers that self-hosted sandboxes use. Webhook-triggered workers are the exception, because a self-hosted server sends no webhooks.

1. **Find the admin CLI.** The environment and its key are created with `cma-server-admin`, not in the Claude Console. The tool is at the top of the release archive, so run it from there.

2. **Choose `-base-url`.** Pass the address where workers reach the server. For workers on the quickstart stack's machine, that is `http://127.0.0.1:8400`. For workers on another machine, it is the `https` address of the TLS proxy in front of the server. The admin CLI calls the same address, so run it on a machine that can reach it.

3. **Run `bootstrap`,** with the server API key in `ANTHROPIC_API_KEY`:

```bash
echo "$ANTHROPIC_API_KEY" | ./cma-server-admin bootstrap \
  -base-url http://127.0.0.1:8400 -name my-env -key-file -
```

4. **Save the output.** It holds a worker start command along with these lines:

```text
export ANTHROPIC_BASE_URL='http://127.0.0.1:8400'
export ANTHROPIC_ENVIRONMENT_ID='env_...'
export ANTHROPIC_ENVIRONMENT_KEY='sk-ant-oat01-...'
# key id: 'etok_...'  expires: '...'
```

The key appears only once. Put the key, its ID, and its expiry in your secret manager.

5. **Plan the replacement.** The environment key stops working after 365 days, so replace it before that date.